micro1's recruiting platform uses Claude for five tasks, according to Anthropic's case study. It evaluates technical skills through dynamic conversations and provides consistent, unbiased assessments. It creates anxiety-free interview experiences for candidates and generates comprehensive interview reports. Finally, it enables candidate evaluation 24/7, so that applicants can be assessed across time zones.